**`/login` during a session and skill sync**

`/login` signs a Claude Code terminal session in with a claude.ai account, which is one requirement for syncing the skills enabled on that account. When the command is run in the middle of a session, syncing doesn't begin in that session. Claude Code has to be restarted first. Terminal syncing also requires Claude Code v2.1.273 or later.